The "monitor the limit" guardrail has two parts for a non-promptable Claude Platform offering, which relies on limits enforced by its product. One part looks at output: watch for replies that go past the limit. The other looks at people: throttle or block those who repeatedly try to get around it. It belongs to the guardrails that keep limits working.